Suppose an application gets good answers from the Claude API but takes too long to receive them. The goal is a shorter wait with output quality left intact, and candidate changes need testing against both requirements. Claude Code offers a way to test changes that cut the wait while preserving quality, through the Claude API skill. The command to run there is:

```
/claude-api latency-optimize
```